**Pairing before and after events for one tool call in the Agent SDK**

Suppose a Claude Agent SDK application logs each tool call twice, once from a `PreToolUse` hook and once from a `PostToolUse` hook, and needs to know which entries belong together. The value linking them is handed to the callback after the input data and before the context. It can be missing, since TypeScript types it `string | undefined` and Python `str | None`.

```typescript
const trace: HookCallback = async (input, toolUseID, { signal }) => {
  console.log(toolUseID);
  return {};
};
```

That middle argument is the tool use ID.